A nightly job that Hannah built asks Claude Code for a code review with nobody at the keyboard. On one freshly prepared checkout, the review declines to run.

Her job uses `/ultrareview`, and Claude Code 2.1.277 (September 18, 2026) changed that command to refuse in non-interactive sessions when the repository has no base branch or shared history. Hannah should check that the job's checkout has both before the review step.

The same release improved what `/ultrareview` says when there is nothing to review. Its messages began stating which case applies and offering a command that reviews the latest commit, so the output tells her what to try next. A brand-new repository got its own handling: its first commit is reviewed in full.